A subject containing "call" or "schedule" does not always belong to an invitation. In the Claude Agent SDK email agent demo, such an email passes the keyword filter and is analyzed by Claude, yet the user is not notified and the message is neither labeled nor starred when the answer says it is not a meeting request. The second gate is one TypeScript line placed after `context.callAgent` returns its result as `details`: `if (!details.isMeetingRequest) return;`. It belongs to the Meeting Request Extractor listener, the demo script that runs on the `email_received` event.